The FA (formative assessment) follow-up prompt in Anthropic's `k12-lesson-differentiation` skill comes after Claude generates the default tiered social studies plan. It asks the teacher: "Do you have any recent signals about where students are — a vocabulary check, a prior sourcing task, or exit ticket results?" The skill's social studies reference treats the answer as a useful refinement and not a required input. Its reasoning is that such data mainly confirms which of two default barriers, vocabulary or sourcing routine, to weight more heavily, and rarely changes the scaffold type entirely.